The C3 Framework, as Anthropic's `k12-lesson-differentiation` skill describes it in its social studies reference, is an inquiry design framework and not a standards document. Claude is told to draw on it for instructional design principles, namely the inquiry arc, sourcing, argumentation and civic action, while deferring to state standards for what students must know and be able to do. Even when a teacher references C3 directly, content scope stays anchored to the state standard.